**Stops on a Claude agent task**

A stop is a limit enforced from outside the model, by your code or by the Claude API. A timeout counts seconds, a turn cap counts model calls, and `max_tokens` counts tokens. Each one should sit above what healthy tasks need, so that only runaway tasks trigger it. The application also has to decide what the user sees when a stop fires, for example a partial answer, a retry, or a handoff.